An open-hardware maker inherits a read-only list of 1,150 GitHub repositories that colleagues built by hand in claude.ai. A new script reads and resends it without trouble, but appending one repository fails.

The Claude Tag API (beta, available to Claude Enterprise organizations only) tolerates oversized lists. A Bundle, the instructions and access attached to Slack channels or workspaces, can hold more than 1,000 entries in a list when it was filled in claude.ai. You can read that list, send it back, and remove entries from it.

Adding is different. An Update Bundle Repositories request that adds an entry must bring that list down to 1,000 distinct entries in the same request, or it returns `400` with `repository_limit_exceeded`. To add one repository here, the script keeps at most 999 existing entries and includes the new one. Every entry it leaves out of the list is removed.